**Tabletop exercise: a possibly exposed TLS key on an MCP Tunnel**

*Scenario.* Your team runs MCP Tunnels (private beta) so that Claude can call MCP servers in your private network. Someone reports that the TLS private key of the MCP Gateway, the Anthropic-provided component that routes those calls, may have been copied. Suspicion alone is enough to begin, and the same response covers tunnel credentials or any other part of the system.

*Response, in order.*

1. Stop the deployment immediately with `helm uninstall` or `docker compose down --timeout 0`.
2. Remove the MCP servers from Claude under Organization Settings → Connectors.
3. Archive the tunnel via the API.
4. Contact Anthropic so that they can investigate.
5. Re-provision a fresh tunnel and rotate the OAuth tokens on the MCP servers.
6. Review logs before restoring service.

*Debrief questions.*

Did every MCP server require OAuth as the MCP spec describes? If the tunnel and TLS layers fail, application-layer OAuth still blocks unauthorized tool invocation.

Is SSO enabled for the claude.ai organization? Tunnel tokens come from the claude.ai Console, and enforced SSO lets your identity provider's session controls govern admin sessions.

How far could traffic reach? `allowed_ips` should hold the smallest CIDR ranges covering the MCP servers, the gateway and cloudflared (Cloudflare's tunnel agent) should have only required network access, and servers should expose only necessary functionality.

How was the key stored? The `tunnel-data/` directory on Compose, or the credentials Secret on Helm, needs appropriate file permissions, encryption at rest and secrets management.

Was routine upkeep in place? That means alerts on warnings, errors and unusual log patterns, regular certificate rotation (immediate when compromise is suspected), and prompt gateway updates with images pinned by SHA256 digest.